**Q: I just found the clinical-trial-protocol skill in Anthropic's healthcare repo. How much of the safety reporting part of a protocol does it actually draft?**

In the anthropics/healthcare repository, the skill's Step 4 operations subskill, `04-protocol-operations.md`, instructs Claude to write five reporting subsections, each with a target length. They are 8.3.5 Adverse Event Reporting (about 50 lines), 8.3.6 Serious Adverse Event Reporting (80 lines), 8.3.7 Reporting Events to Participants (30 lines), 8.3.8 Events of Special Interest (30 lines) and 8.3.9 Reporting of Pregnancy (40 lines). These belong to Section 8.3 of the protocol, on adverse events and serious adverse events.

The result is a preliminary protocol only. The skill's README says it does not constitute FDA or IRB approval and is not medical, legal or regulatory advice.